The messages that should appear inside a recipe-sharing web app are not showing up, and Fatima, the front-end developer who wired them in, cannot tell whether the problem is in her setup or in how the components render. The app is written in React, and the messages come from her team's notification service.

If that service is Knock, the `knock-in-app-ui` skill in the Knock plugin for Claude matches her problem. The skill gives guidance for implementing Knock in-app UI in a web app, and its focus is on setting up, rendering and debugging Knock guides in React. Those three activities cover what Fatima is unsure about: the initial configuration, getting the guides on screen, and tracking down why they fail. The skill ships with the Knock plugin in the Claude plugin marketplace on claude.com, together with six other skills and an MCP connection to mcp.knock.app.